When a Zoom Team Chat integration needs to refer to a particular user or a particular bot, it does so with an identifier. The partner-built Zoom plugin for Claude, which helps plan, build and debug Zoom integrations, covers these identifiers in a quick guide inside its team-chat skill. According to that guide, the identifier for both users and bots in Team Chat contexts is the JID. The file is `jid-formats.md`, in the anthropics/knowledge-work-plugins repository.